Two nested lists surround the words of an instruction sent to a Claude Managed Agents session from Python. The text sits in a `text` block, the block sits in a `content` list, and the event that owns that list sits in an `events` list. The event's type is `user.message`, and the method that sends it is `client.beta.sessions.events.send`:

```python
message = {
    "type": "user.message",
    "content": [{"type": "text", "text": "Review the auth module"}],
}
client.beta.sessions.events.send(session_id=session.id, events=[message])
```

To see all the resulting events, have the stream open ahead of the send.